**Does my login page really need a Cancel link?**

*Our login page has never had one. A colleague says sign-up from a Claude connector requires it. For what?*

It covers one outcome of that beta flow. After someone picks **Continue with Claude**, your server saves Claude's authorization request and sends its own sign-in request to `auth.claude.com`. That sign-in request can return `access_denied`.

When it does, the flow isn't over. Keep Claude's saved request and show your login page, which must offer a way to cancel at that point. The person can log in there and carry on to your permission screen, or they can cancel. Only after a cancel do you redirect with `error=access_denied`, using the `redirect_uri` and `state` from Claude's request.